**Where the house style goes after a move**

A regional newspaper has a Claude copy-editing agent. Every request in its Messages API loop repeats the same model name and the same standing instructions, and a long style guide is pasted in as well. The developer is moving to hosted infrastructure and asks where these pieces belong.

In Claude Managed Agents (beta), the system prompt and model are the same fields as before, but they are set on the agent definition. In the Python SDK:

```python
agent = client.beta.agents.create(
    name="Copy Editor",
    model="claude-opus-5-6",
    system="Edit articles to match the newspaper's house style.",
    tools=[{"type": "agent_toolset_20260401"}],
)
```

Context can be injected in three ways: through the system prompt, through file resources, or through skills. The newspaper could keep its short instructions in `system` and supply the style guide as a file resource.